**Q: I'm new to Anthropic's small-business plugin. During setup, will it tell me which bookkeeping software or CRM I should be using?**

No. Onboarding follows the plugin's connector neutrality rule, written in `shared/connector-neutrality.md` in the anthropics/knowledge-work-plugins repository, and its instruction for setup is "Ask, never recommend." A connector is the link between the plugin and an outside tool such as a ledger, CRM or mailbox. Onboarding asks what you already use for bookkeeping, for customers and for mail, and it does not propose a vendor for any of them. The file describes this as Anthropic's positioning for the plugin: the owner's tool set decides what gets called, and the plugin never decides which vendor an owner should have.